Sam, an IT administrator at a fabrication shop, gets a ticket from an engineer who wants to close her CAD program, go home, and have Claude pull a chute model from a server and work on it in her absence.

The design-space-explore skill in the Claude for Manufacturing plugin, which generates variants of an existing CAD model, does not allow this. Its Autodesk Fusion connection is desktop only. It acts on the open document through command-based operations on live geometry, and there is no server-side fetch path. If the document is not open on the user's machine, there is nothing for the skill to act on. Sam's reply to the ticket is simple: the chute model has to be open in the Fusion desktop app on the engineer's own machine for the skill to work on it.